A sole practitioner who advises local dental offices on staffing has nobody above him. Questions about who approves his decisions make no sense for his office.

When he selects "Solo / small firm (no hierarchy)" in the cold-start-interview skill of the employment-legal plugin, from Anthropic's claude-for-legal repository, the interview changes. The skill tells Claude to skip or reframe escalation-chain questions. Claude does not ask "who approves above your threshold." It asks "when do you call in outside counsel or a colleague for a second opinion."

In his practice profile, escalation therefore maps to "consult" and not "route for approval." The escalation table built at the end of the interview has no internal tiers above him. It lists outside counsel, an insurer, or "no further escalation" instead.